The size limits of Claude Mythos 5.2 are a context window of 1M tokens and a maximum output of 128K tokens. The output figure is the limit for the synchronous Messages API. As for modalities, a request may contain text and images, and the reply is text. Claude Fable 5.2 shares these specifications, since it is the same model; Mythos 5.2 additionally requires the organization to be verified through an Anthropic verification program.